An aliased `admin` provider block lets one configuration hold both organization and Managed Agents resources on the Claude API, as long as the workspace already exists. In Anthropic's beta Terraform provider, the second block sets `alias`, `organization_id` and a `profile` naming the organization-level profile. Every organization resource and data source then sets `provider = anthropic.admin`.

```hcl
provider "anthropic" {
  organization_id = var.organization_id
}

provider "anthropic" {
  alias           = "admin"
  organization_id = var.organization_id
  profile         = "admin"
}
```